**Our session has two github.com repos and one on GitHub Enterprise Server. I assumed the git proxy would handle the github.com ones and skip the third. Why did the whole thing fail?**

The Anthropic git proxy doesn't serve part of a session. On a Claude Code self-hosted runner (public beta, Team and Enterprise plans) started with `--use-anthropic-git-proxy`, a single repository on a host other than github.com means Anthropic serves none of that session's git, so your two github.com repositories go unserved too. GitHub Enterprise Server counts as another host. The session fails to start, and the runner logs a `[runner:warn]` line containing `the server withheld Anthropic-managed git for this session`. To fix it, turn `--use-anthropic-git-proxy` off for the runners in that environment, which then need their own git credentials for every host.